**Q: I'm tidying our EFS Terraform for Google Cloud. Is the `contents` line just boilerplate I can delete?**

Leave it in. When your platform offers Enterprise Frontier Safeguards (EFS, beta) on Claude models on Google Cloud (Google managed), this line in the `anthropic_cms` module block of `main.tf` is what lets you review possible misuse:

```hcl
contents = "records_transcripts_cases"
```

With it in place, your Cloud Storage bucket holds three kinds of content:

- records, which are encrypted copies of prompts and responses
- Safety Cases
- readable text copies of flagged prompts and responses

Note the difference between the first and last items: records are encrypted copies, while the readable text copies are of prompts and responses that were flagged.